**`approval.status: draft` in the geometry estimate**

`approval.status` is the field of the claude-for-manufacturing plugin's geometry estimate that shows whether the estimator has ruled on the model at Gate 3. A value of `draft` blocks rung 3 of `quote-build`'s hours ladder for that line, so hours derived from the unconfirmed model do not reach a quote. The one exception is when the estimator says so in the run. The internal sheet then records who said so and that the model was unconfirmed.

```yaml
approval:
  status: draft
  by: null
  at: null
  note: null
```